**Covering an apex domain and its subdomains in one Claude Tag entry**

*I remember wildcards as matching one label only. Do I need separate hosts for `a.b.example.com`, and what about the bare domain?*

Claude Tag's wildcard goes deeper than one label. In a Bundle's domain entry, `*.example.com` matches every host under `example.com` at any depth, so `a.b.example.com` is included. The bare `example.com` is left out, and writing `example.com` matches that single host and no subdomains. To cover both, list both:

```json
{
  "match": {"hosts": ["example.com", "*.example.com"]},
  "action": {"type": "allow"}
}
```

Write hosts with no scheme, port or path: `https://example.com:443/docs` isn't a valid host. The Claude Tag API is in beta and available to Claude Enterprise organizations only.